**Input totals inflated by cache attributes**

A dashboard that adds prompt cache reads and writes to the input count on Claude OpenTelemetry spans reports too many tokens for requests that use the cache. Both kinds of cache token are part of the input figure to begin with. To correct the total, remove the cache attributes from the sum and take input usage from `gen_ai.usage.input_tokens` alone.